Six months into a Claude Enterprise rollout, a regional airline's digital team still measures uptake by emailing department heads. Crew schedulers chat with Claude, marketers share projects, and a few developers use Claude Code. The replies arrive late and never cover the whole company.

The Claude Enterprise Analytics API gives the team measured data in place of those emails. It is built for Claude Enterprise organizations and reports organization-wide engagement, adoption, and cost data across Claude products, including chat, projects, Claude Code, and more. That breadth is why it suits an airline where most Claude users are not programmers.

The credential is an Analytics API key, created in claude.ai rather than in the Claude Console. The organization's primary owner creates it on the API settings page with the `read:analytics` scope. The cost portion applies to usage-based Enterprise plans; on seat-based plans it reflects usage credits only.